**Deleting an environment on Claude Platform on AWS: same bearer token?**

We moved to Claude Platform on AWS. I figured I could keep my old delete command with the Anthropic key and just swap the hostname. Is that all?

**Answer:** More than the host changes. Anthropic's AWS example for the beta Delete Environment endpoint signs the request with AWS SigV4 using your AWS credentials, and it adds a session token header and a workspace header:

```bash
curl https://aws-external-anthropic.$AWS_REGION.api.aws/v1/environments/$ENVIRONMENT_ID \
    -X DELETE \
    -H 'anthropic-version: 2026-10-21' \
    -H 'anthropic-beta: managed-agents-2026-04-01' \
    --aws-sigv4 "aws:amz:$AWS_REGION:aws-external-anthropic" \
    --user "$AWS_ACCESS_KEY_ID:$AWS_SECRET_ACCESS_KEY" \
    -H "x-amz-security-token: $AWS_SESSION_TOKEN" \
    -H "anthropic-workspace-id: $ANTHROPIC_AWS_WORKSPACE_ID"
```

The region appears twice, once in the hostname and once in the `--aws-sigv4` string. The `/v1/environments/$ENVIRONMENT_ID` path, the version header and the Managed Agents beta header match the direct Claude API call.